On Monday morning Diego, who maintains listings for an electronics store, learns that dozens of items are not showing properly on Google. Opening each one would take hours, so he wants to know which problems affect the most items and how to resolve them.

The Windsor.ai for Shopping Feeds plugin for Claude includes a command for this:

```
/feed-issues
```

It lists Google Merchant Center products that are disapproved, demoted or pending. The results are grouped by issue, and each issue comes with the number of products affected and the fix.

That grouping lets Diego compare the counts, pick the issue that touches the largest number of products, and read its fix first. Pending products appear in the same report as disapproved and demoted ones, so he sees all three states together.